**Razorpay plugin: the merchant dashboard claim**

The Razorpay plugin, according to its listing in the Claude marketplace, turns Claude into a merchant dashboard that retrieves real-time business insights. The listing's own phrase for the result is an "intelligent merchant dashboard". It states two benefits for merchants: help in understanding payment trends, and help in reconciling transactions faster, with less friction.